Rosa maintains the security baseline for a water utility's Windows fleet. A colleague packaging Claude Desktop for Claude for Government has asked her to switch on Developer Mode everywhere, on the theory that the app does not come through the Microsoft Store.

She can decline: Windows Developer Mode is not required to install the Claude Desktop `.msix`. What the package does need is a Windows policy that lets trusted app packages install from outside the Microsoft Store. The relevant setting is **Allow all trusted apps to install**, which corresponds to the `ApplicationManagement/AllowAllTrustedApps` policy. If her baseline configures that setting, Rosa should set it to enabled before the package is pushed to devices.